**Why does line order matter here? In the ticket routing evaluation code, `usage` gets read before the refusal check.**

Some Claude API refusals are billed, so a declined ticket can still add to your cost. Anthropic's Python evaluation function captures the token usage first, which makes it available on the early return for a refusal as well as on the normal path:

```python
usage = message.usage
if message.stop_reason == "refusal":
    return "", "", False, usage
```

The four returned values are the summary, the intent, whether the prediction was correct, and the usage. For a declined ticket the first two are empty strings and the third is `False`, but the fourth still carries that call's usage statistics, so you can include it when you calculate cost per classification.